**Which KYC Screener tier writes the escalation file**

The file `./out/escalation-<packet>.xlsx` is produced by the tier that holds write access in the KYC Screener managed-agent template, part of Anthropic's `anthropics/financial-services` repository. That tier has no contact with untrusted onboarding documents and uses no connectors. Its toolset consists of `Read`, `Write` and `Edit`. The template labels it the Write-holder, and its name is `escalator`.